**Recipe: staging an uploaded file for a scanner (Python)**

An AI security server for Inference hooks (Claude Enterprise; file checks are in beta) may want to pass an upload to a scanning tool. This helper runs after signature verification and writes the bytes from a file frame to disk.

```python
import base64
import logging
import tempfile


def stage(frame):
    content = frame["file"]["content"]
    logging.info("file frame %s, content %s", frame["request_id"], content["type"])
    if content["type"] != "base64":
        return None  # not_sent: decide from the rest of the frame
    with tempfile.NamedTemporaryFile(delete=False) as out:
        out.write(base64.b64decode(content["data"]))
    return out.name
```

The branch follows the two forms of `content`. Type `base64` has `data`, the whole file as the upload route received it, in padded RFC 4648 section 4 base64. Type `not_sent` has a `reason` instead: `not_supported` when the route doesn't send content, `not_enabled` when the organization hasn't turned content on, or `null`.

The path is generated locally and owes nothing to `file_name`. The caller can choose that name, Anthropic may clean or shorten it, and it need not match the file. When an upload replaces a stored file, `file_name` is even the stored file's name, while the other `file` fields describe the new file, and the frame doesn't reveal that a replacement took place. `media_type` and `size_bytes` are poor guides for picking a parser or a buffer too, because the caller can influence both.

Treat the staged bytes as hostile. They are what the caller sent, unchecked, and may be malformed or built to harm a parser.

The log line records only `request_id` and the content type. `actor`, `file_name`, and `content` can each hold personal data and belong outside general-purpose logs.